"Champion job change" is one of the five contexts in the tone table of the Common Room plugin's compose-outreach skill. When a champion has moved to a new job, the skill's formats guide calls for a warm, congratulatory tone. The approach has an order to it: "Celebrate them, then gently explore new opportunity". The Common Room plugin is partner-built and is published in Anthropic's knowledge-work-plugins repository on GitHub.